**Q: I was browsing Anthropic's knowledge-work-plugins repo on GitHub and found a Zoom plugin with a folder for contact center web stuff. What is that piece for?**

That is the `contact-center/web` skill, part of the partner-built Zoom plugin, a Claude plugin for planning, building and debugging Zoom integrations. The skill covers the Zoom Contact Center SDK for Web. Its description names four kinds of work it is meant for: embedding web chat, video and campaigns; handling engagement events; building app-context integrations; and Smart Embed workflows that use `postMessage`. The description reads: "Zoom Contact Center SDK for Web. Use for web chat/video/campaign embeds, engagement event handling, app-context integrations, and Smart Embed postMessage workflows." The file lives at `partner-built/zoom-plugin/skills/contact-center/web/SKILL.md`.